**Will Anthropic remind us about an open Safety Case?**

*We figured we could watch only Safety Notices and act whenever a reminder shows up. Is that enough?*

It isn't. A Safety Notice is a message from Anthropic about your Safety Cases or organization, but you shouldn't count on one arriving for each open case. A Safety Case that has no file in your Case bucket receives no automatic reminder, so a notices-only workflow could overlook it. Track open cases directly with the Safety Cases API (beta, part of the Compliance API): list them regularly from `/v1/compliance/review/cases`, filtering with `updated_at[gte]`. If Anthropic gets no valid response within 7 calendar days of `created_at`, the close reason is `window_ended`.